# Enterprise oversight of Claude for M365

Claude for M365 is the family of Office add-ins made up of Claude for Excel, Claude for PowerPoint, Claude for Word and Claude for Outlook. An enterprise administrator who deploys it can study the security architecture of the chosen deployment mode, and can connect audit logs, usage analytics and spend tracking to tooling that the organization already operates.

## Two deployment modes

The deployment mode determines the path that a request takes.

- **Anthropic first-party.** People sign in with their Claude accounts, and the add-in's requests go directly to Claude.
- **Third-party platforms.** Requests are routed through Amazon Bedrock, Google Cloud Vertex AI, Microsoft Foundry, or an LLM gateway.

## Architecture diagrams

Anthropic's Trust Center publishes architecture diagrams for Claude for M365. They trace how user prompts, document content and responses move among three parties: the Office add-ins, Claude, and the customer's own infrastructure. The first-party diagram and its third-party companion are listed side by side in the Trust Center resources, and filtering for "Claude for Excel, PowerPoint, Word" brings them up. An administrator should read the diagram that matches the planned mode before rollout begins.

## How the mode affects reporting

The mode also decides where usage and cost figures are found. The usage analytics and spend tracking features of Claude for M365 apply only when users sign in directly with their Claude accounts. An organization that connects through Amazon Bedrock, Google Cloud Vertex AI, Microsoft Foundry or an LLM gateway follows usage and spend in its cloud provider's billing console and in its gateway's logging instead.